A screenwriting assistant resends the whole script with every request, and the script gains scenes all afternoon. Its developer, working in early January 2025, kept a side table of how far each earlier request had been cached so he could reason about what would be reused.

Prompt caching is the Claude API feature for caching and reusing prompt content. When it left beta on December 17, 2024, it was described as reducing costs by up to 90 percent and latency by up to 80 percent; those figures are upper bounds. On January 15, 2025, it became easier to use: once a cache breakpoint was set, the API automatically read from the longest previously cached prefix. A prefix is the opening stretch of the prompt. He still had to set the breakpoint, but finding the longest cached portion became the API's job.